`videoHelper.startVideo()` and `audioHelper.startAudio()` are the last two calls in the Android session join example of the Zoom plugin's Video SDK skill, with video started first and audio second. They come after the check on the join result, in line with the pattern's note: "Start local media after join success." The Zoom plugin is partner-built and published in the anthropics/knowledge-work-plugins GitHub repository.

```kotlin
check(joinResult.isSuccess) { "Join failed" }

videoHelper.startVideo()
audioHelper.startAudio()
```